A recruiting platform's Python script, pinned to an SDK release older than 2.3.0, fails whenever it tries to list the end-user records it keeps on Claude Models on Google Cloud (Anthropic managed).

These records are user profiles, and the platform supports create, retrieve, list and update; the docs don't list delete for it. The failure comes from the client: older releases send profile calls to the workspace URL. That affects:

| SDK | Fails before |
|---|---|
| Python | 2.3.0 |
| Java | 3.3.0 |
| PHP | 1.3.0 |
| TypeScript `@anthropic-ai/google-cloud-sdk` | 1.1.1 |
| C# `Anthropic.GoogleCloud` | 1.0.1 |

There are two fixes. The team can move to the latest SDK client, or, if the pin has to stay, call the organization-level base URL for these requests. Go and Ruby clients before 2.3.0 fail too, in other ways.